`LanguageModel` is the role that Claude took in Apple's Foundation Models framework through a Swift package that Anthropic released in beta on June 9, 2026. The package added Claude as a server-side `LanguageModel`. Swift apps could then call Claude through `LanguageModelSession`, the same API that serves Apple's on-device model. The supported platforms were iOS 27, macOS 27, visionOS 27, and watchOS 27 (beta).